**Q: I can't reach the online quickstart for Zoom's React Native Video SDK from my locked-down machine. What do I check my work against?**

Use the local package together with the crawled docs and reference as your baseline. That is the recommendation in the React Native Video SDK troubleshooting notes of the Zoom plugin for Claude, a partner-built plugin in the anthropics/knowledge-work-plugins repository. The notes warn that direct remote verification of the quickstart can fail in environments where DNS or network access is restricted. They postpone the check rather than drop it: once network access is available, you should verify the quickstart.